A procurement manager at a furniture maker asks how much the company's discount saved on Claude last month, and how many calls were made. The developer's current workaround is a hand-kept price sheet plus a counter in the application logs.

The beta Usage and Cost Analytics API supplies what the legacy Usage and Cost API lacked. Rows from `/v1/organizations/analytics/cost` include `list_amount`, the cost at list prices, beside `amount`, the cost after discounts and before credits. Amounts are strings in cents with six decimal places, so `"123.45"` becomes `"123.450000"`. Cost rows also name the actual `service_tier` rather than only `standard` or `batch`.

Both endpoints add `requests`, although it is `null` when cost is grouped by `cost_type` or `token_type`. Rows from `/v1/organizations/analytics/usage` add `total_tokens`. Code execution, absent from the legacy usage report, now appears as usage rows with `model: null`, which his parser must tolerate.